Claude has two advantages over traditional machine learning (ML) for businesses whose ticket categories shift or whose customers are international. First, it adapts easily to new classes or changed class definitions without extensive relabeling of training data, whereas altering an established ML approach is laborious and data-intensive. Second, it classifies support tickets in various languages, while traditional ML typically requires a separate model or an extensive translation process for each supported language.